Customers of a 3D-printing shop saw conversations close before their print estimate came back. The shop had recently turned its slow estimator into an async tool, one whose call can still be running when Claude's response ends, and had kept its original loop.

That loop follows the basic manual pattern for the Claude Messages API: while `stop_reason` is `tool_use`, run the tool and send results, and otherwise return the response as final. The first response with any other stop reason ends everything. With async tools, a call can still be in progress at that moment, even when the stop reason is `end_turn`, and its result has to be sent once it is ready.

Switching to the SDK tool runner does not solve this, since it does not support async tools either. The shop needs a purpose-built async tool loop.